Tags in Mixpanel are handled from Claude through three tools: Create-Tag, Rename-Tag and Delete-Tag. Issues have two, Get-Issues and Dismiss-Issues, while Get-Lexicon-URL is the one tool whose name refers to Lexicon. This group of six comes with the Mixpanel connector, which is listed in the Claude marketplace on claude.com.